An apartment-maintenance chatbot runs a home-made check that roles must alternate. It fires when a tenant's answer from Claude lands while a summary of the chat is still being written, leaving two `assistant` messages side by side.

With on-demand compaction (Claude API beta, header `compact-2026-09-04`), that shape is valid as long as the `compaction` block comes first:

```json
[
  {"role": "assistant", "content": [
    {"type": "compaction", "content": "Summary of the conversation: the tenant reported a dripping faucet and asked what to try.", "signature": "EuYBCkQY..."}
  ]},
  {"role": "assistant", "content": "Close the valve under the sink first."},
  {"role": "user", "content": "Done. What next?"}
]
```

The API puts the summary where the block stands and gives Claude all later messages unchanged. The reply about the valve arrived too late for the summary to cover it, so it stays and follows the block. Compaction in the background is built on this behavior. The fix is to relax the alternation check.